**Where do I start with remote MCP in Claude Code, and how do I find servers worth trying?**

Anthropic pointed to two places when it announced remote MCP server support in Claude Code on June 18, 2025. For getting started, it directs users to its documentation. For finding servers, it offers its MCP directory, which lists recommended servers. A remote MCP server is run by a vendor and exposes tools and resources that Claude Code can use, so you can connect your tools and data sources without managing a local server.